**I added a plugin marketplace through Claude Code's managed settings and assumed it would stay as it is. Our 3P desktops are now on Claude Desktop 20.24353.0. Was my assumption right?**

Not on that version. From Claude Desktop 20.24353.0 on third-party (3P), a marketplace defined in Claude Code's managed settings auto-updates by default in local Code sessions. The default is off only when the marketplace's `ref` is a full commit SHA.

You have two ways to hold one marketplace still. Pin its `ref` to a full commit SHA, or add this line to that marketplace's entry:

```json
"autoUpdate": false
```